# Trace: two exports and two waits with Claude async tools

An analytics agent built on the Claude Messages API with `claude-opus-5-6` has started two exports. The application answered each call with a running result (a `tool_result` with `status: "running"`) that named its job: `exp-7` for `toolu_01` and `exp-8` for `toolu_02`. The wait tool, `wait_20261101`, is in `tools`.

The next response has `stop_reason` `tool_use` and a single call, shaped like a call to any tool that the application runs:

```json
{ "type": "tool_use", "id": "toolu_03", "name": "wait", "input": { "timeout_seconds": 120 } }
```

The API does nothing with the optional `timeout_seconds`; it is Claude's limit for this wait. Calls are running and `wait` stands alone, so the application holds it, meaning it sends no answer yet. No connection stays open, because the response has already come back. The hold ends at the earliest of a result to send, a user message, or the time limit.

After 120 seconds neither export is done. The application answers with Anthropic's recommended text, `No news. The wait ended after 120 seconds.` In this run Claude calls `wait` again as `toolu_04`, and `exp-7` finishes during that hold:

```json
{
  "role": "user",
  "content": [
    { "type": "tool_result", "tool_use_id": "toolu_04", "content": "A result arrived." },
    { "type": "tool_result", "tool_use_id": "toolu_01", "content": "Export exp-7 finished: 41,200 rows." }
  ]
}
```

The wait answer is an ordinary result, never a running one, and the late result for `toolu_01` travels in the same `user` message. Repeating `exp-7` can help Claude tell the two exports apart. `A result arrived.` suits a running late result too, and the API doesn't check this wording.